On Claude Platform, the web fetch tool brings live content from specific URLs into Claude's context, retrieving webpages and PDF documents in full. The feature is stable. It fits the case where the developer already knows which page or document Claude should read. One warning governs where it belongs: if Claude processes untrusted input alongside sensitive data, enabling web fetch creates a data exfiltration risk, meaning that sensitive information could be carried out of the environment. Use the tool only in trusted environments or when the data being handled is non-sensitive.